"Share something you built" is one of the closing exercises in the Claude Academy course "Introduction to Claude Cowork". It asks a Claude Cowork user to pass something along to their team: a use case that proved valuable, a workflow that produced great results, or a skill they have built. Sharing of this kind can help teammates get more comfortable working with Claude.